**Using Claude Cowork away from the desktop**

A freelance translator has been using Claude Cowork on the computer in her home office. She is about to spend a month visiting family with only her phone and a borrowed computer that has a browser. She wants to know whether she can still reach Cowork.

Anthropic addressed this in the claude.com changelog on July 7, 2026, in an entry titled "Claude Cowork is now available on web and mobile." It says Cowork now runs on web and mobile, not only on desktop. The entry was labeled Beta and listed for Individual accounts.

The changelog's image shows both routes: Claude.ai in a browser set to Cowork, and a phone displaying the Cowork task list. Access was rolling out over several weeks with the Max plan first, so when it reached her depended on her plan.